Two states have published Medicaid manuals with limited reach. Physician, DME and Pharmacy each lack a standalone manual in New Hampshire, even though its MMIS portal carries Volume I and 30 per-type Volume II PDFs. Hawaii runs mostly on managed care, which leaves the 21 chapter PDFs of its Med-QUEST fee-for-service Provider Manual as a residual document. Both limits are stated in the `STATES.md` scrape checklist within the fraud-detection skill of Anthropic's `anthropics/healthcare` repository.